Adaeze is valuing a company that carries far more debt today than it intends to hold in the long run. She must choose one discount rate and is unsure which mix of debt and equity to weight it by.

The rate is the weighted average cost of capital (WACC). The initiating-coverage skill's valuation reference, in Anthropic's financial-services repository, defines it as:

```
WACC = (E/V × Cost of Equity) + (D/V × Cost of Debt × (1 - Tax Rate))
```

E/V is the market value of equity over total value, and D/V is the market value of debt over total value. The reference says to use the target capital structure, not the current one, if the two are significantly different. Since that describes Adaeze's company, she takes her weights from the target structure.